**Q: How can our monitoring check that the Claude Code self-hosted Agent Proxy is up?**

Use the proxy's optional health listener on port 8081. To make it reachable from monitoring or probes, set the `SELF_HOSTED_AGENT_PROXY_HEALTH_ADDR` environment variable to `:8081` in the example unit:

```
SELF_HOSTED_AGENT_PROXY_HEALTH_ADDR=:8081
```

Then restrict inbound access to port 8081 so that only your monitoring, probes, and load balancer health checks can connect. This port is separate from the proxy's main listener, 8443 in the examples, which serves your runners. It also differs from the health port of runners and the orchestrator, which is 8080 unless `--health-port` is set. The Agent Proxy is in public beta.